A veterinary-clinic scheduling company sells its Go assistant, which runs on Claude Fable 5.2 (`claude-fable-5-2`), in two editions. One calls the Claude API directly and the other builds its client with a `bedrock.With...` option. Both editions should let a backup model answer when a request is declined.

The feature is refusal fallbacks, and in the Claude Go SDK the platform decides the mechanism.

- **Claude API, or Claude Models on Google Cloud (Anthropic managed):** the server-side `Fallbacks` parameter is documented for these two only. It goes on `client.Beta.Messages.New` with the `anthropic.AnthropicBetaServerSideFallback2026_07_01` beta.
- **Any other platform:** register the client-side middleware from `lib/betafallback` with `option.WithMiddleware(betafallback.BetaRefusalFallbackMiddleware(...))`.

The first edition takes the parameter and the second takes the middleware. In the second, the middleware must be passed to `anthropic.NewClient` ahead of the `bedrock.With...` option, because after it the middleware silently does nothing.